**Q: I already know the basics of MCP. Does Anthropic have anything more advanced than an intro, and how big a commitment is it?**

Yes. Claude Academy, at academy.claude.com, has a course titled "Model Context Protocol: Advanced Topics". Model Context Protocol is the full name of MCP. The course contains 11 lessons, and its outline is divided into three sections. "Core MCP features" comes first and includes lessons such as "Sampling" and "Roots". Next is "Transports and communication", which includes "JSON message types" and "The STDIO transport". The last section is "Assessment and next steps", where you find the quiz and the completion badge.